**Why Claude asks before touching an app on your Mac**

When a session first calls for a particular app, the Claude Code CLI pauses with a terminal prompt. It names the apps Claude wants to operate, lists additional requests like clipboard access, and, where Claude would take full control of the screen, counts the other apps to be hidden. The answers are **Deny** and **Allow for this session**. The prompt appears because turning on the `computer-use` MCP server grants no blanket access to apps. Computer use runs on macOS 14 or newer for Pro, Max, and Ultra, and in public beta for Team and Enterprise.